Video editor Sasha moved from a Windows PC to a Mac. On Windows, a colleague had taught her to map the studio's share to a drive letter before using it with Claude Desktop on third-party (3P). Now the share appears under `/Volumes/`, and she is unsure what the equivalent step is.

On macOS, Claude Desktop on 3P treats network mounts under `/Volumes/` as local folders. Sasha attaches the mounted folder as a workspace folder the way she would attach any other, and the agent can then read, create and modify files inside it. If her administrator has set `allowedWorkspaceFolders` in the managed configuration, the folder must lie inside one of the listed roots, such as `/Volumes/Shared/Projects`.